If you pass system prompt text to Claude Code with `--system-prompt`, `--append-system-prompt` or the `systemPrompt` SDK option, the beta OpenTelemetry traces can record just that text, apart from the complete prompt. It shows up a single time per session, not on every request, as `user_system_prompt` on a `claude_code.llm_request` span. Two things must be on: `OTEL_LOG_USER_PROMPTS`, and the debugging-only detailed beta tracing mode set by `ENABLE_BETA_TRACING_DETAILED=1` with `BETA_TRACING_ENDPOINT`. Organizations must be allowlisted to use that mode interactively in the CLI. Text over the content limit (default 60 KB) is cut, and the stable span schema excludes the field.